Mira maintains a log-analysis service written in Rust. A teammate asks her in a planning meeting whether Anthropic has an official library for their language, or whether they should keep their hand-written HTTP wrapper around the Claude API. She also needs a date for the dependency review.

The answer is the Anthropic SDK for Rust. Its first public beta release was version 0.1.0, published on 2026-12-16. Mira should record it as a beta release when she writes it up. Several versions followed within days: 0.2.0 came out the same day, 2026-12-16, and carried breaking changes, and then 0.3.0 arrived on 2026-12-18, 0.4.0 on 2026-12-21 and 0.5.0 on 2026-12-22. Anyone on her team who tried 0.1.0 on launch day should expect to adjust code when moving to a later version.